Two engineers are debating a database migration in a Slack thread, and Claude, tagged early on for one quick lookup, keeps adding replies. One of them considers kicking it out of the channel just to finish the conversation. Claude Tag, which is Claude working in Slack on Team and Enterprise plans, replies without a mention in any thread it's already in until someone quiets that thread. The light fix is to say so in that thread, which quiets that one thread. Removal is the bigger step, meant for a team that wants Claude Tag out of the channel entirely:

```
/remove @Claude
```

For a single noisy discussion, a message in the thread is enough, and Claude Tag stays available in the rest of the channel.